Parquet files appearing under `safeguards-data/inventory` in a customer-held Enterprise Frontier Safeguards (EFS) bucket on Amazon S3 are daily inventory reports covering every object version. The Terraform setup file sends them back into the bucket itself:

```hcl
destination {
  bucket {
    account_id = local.account_id
    bucket_arn = local.bucket_arn
    format     = "Parquet"
    prefix     = "safeguards-data/inventory"
  }
}
```

That destination belongs to the configurations `anthropic-safeguards-slab` and `anthropic-safeguards-media`. Reports found under plain `inventory` come instead from `anthropic-slab`, which lists `slab/`, and `anthropic-media`, which lists `media/`.